Claude in Chrome, Anthropic's browser extension, gives Claude a way into apps that have no direct connection to it. Anthropic notes that many everyday tools connect directly to Claude but others don't, and names internal dashboards, legacy systems, and vendor portals as examples. With the extension, Claude can work in these apps through the browser.